Twenty-four is the default ceiling on database connections in the pool of a single self-hosted Claude Managed Agents server that uses `store.backend: postgres`. The number is per server, so every server in a deployment has a pool with its own ceiling. An operator can change it, but not to anything below `4`. The setting is `store.pool_max_conns`, with `CMA_STORE__POOL_MAX_CONNS` as its environment variable.